`BetaContainerSkill` is the beta Messages type in the Anthropic Go SDK for a container skill reference, carrying the fields `SkillID`, `Type` and `Version`. It received this name in version 1.68.0 (2026-08-27), having previously been called `BetaSkill`. Its companion type was renamed in the same release, while the request-side type was left alone:

```
BetaSkill       -> BetaContainerSkill
BetaSkillType   -> BetaContainerSkillType
BetaSkillParams    (unchanged)
```